**Reply to a colleague: why your short prompt shows zero cached tokens**

Hi Dana,

You wrote that your Claude API classifier sets `cache_control` on its system block, gets a normal response from Claude Opus 4.8, and still sees `cache_creation_input_tokens: 0`. Your marker is probably fine. The prompt is about 800 tokens, and every model has a minimum length that the prefix (the part of the prompt up to the marker) must reach before it is cached. Falling short raises no error, and the zero is your only signal.

Opus 4.8 requires 1024 tokens. It shares that figure with Claude Sonnet 5, Sonnet 4.6, Sonnet 4.5, Sonnet 4, Opus 4.1 and Opus 4, so switching among those would change nothing. Opus 4.7, Mythos Preview and Haiku 3.5 would put you further away, as they ask for 2048.

Your planned move to Claude Opus 5 does solve it. That model cuts the Opus 4.8 threshold in half, to 512, which means this same request starts writing an entry with no edit to the caching code:

```json
"system": [
  {"type": "text", "text": "<800-token classifier prompt>", "cache_control": {"type": "ephemeral"}}
]
```

Should you pick another recent model, these are also listed at 512, the smallest minimum available: Claude Opus 5.5 and 5.6, Claude Sonnet 5.5 and 5.6, Claude Haiku 5.5, Claude Fable 5, 5.1 and 5.2, and Claude Mythos 5, 5.1 and 5.2. Check the prompt caching docs for the value before you depend on it.

After the switch, send one request and look at `cache_creation_input_tokens` again.

Best,
Ravi